"A very hidden velocity gain for the company" is how Cyera VP of AI Steve Klementowski described employees getting answers that help point them in the right direction. He gave that verdict while conceding two drawbacks: dashboards multiply, and data can be misinterpreted even when a great semantic layer (Cyera's documented tables over its Snowflake data) is in place. The practice he was weighing is self-service analytics, which Cyera staff do through Claude.